A wedding photographer named Lucía wants help sorting years of client folders, but she fears an automated helper might wander into the wrong drive or erase originals.

Her caution fits the product: Claude Cowork, from Anthropic, takes real actions on files and in connected tools. Several controls stay with her. Lucía chooses the folders and tools, and Claude is designed to work only within what she chooses. Deleting anything needs her approval. If she enables permissions settings, Claude shows its plan and waits for her approval before doing anything significant. She can also redirect the task or stop it at any time. For the sorting job, she would select only the client folders, turn on permissions settings and read the plan before approving it.